`differential_expression` and `differential_accessibility` are methods of a trained MultiVI model that compare groups of cells, the first in RNA and the second in ATAC. The scvi-tools skill of Anthropic's bio-research plugin calls both with the same three arguments, `groupby`, `group1` and `group2`. Its example compares Leiden clusters `"0"` and `"1"` by setting `groupby="leiden"`.

```python
de_results = model.differential_expression(
    groupby="leiden",
    group1="0",
    group2="1"
)
da_results = model.differential_accessibility(
    groupby="leiden",
    group1="0",
    group2="1"
)
```